Airmail MCP, the bridge between Claude and the Airmail email client for macOS, connects locally to Airmail on the user's Mac, according to its listing in the Claude marketplace. The listing pairs this with a second statement: "Data retrieved by AI tools is processed by your chosen AI provider." A local link to Airmail therefore does not change who processes what the tools retrieve; that remains the AI provider the user has selected.